**`conversation_preferences` and `cowork_global_instructions` are account-level**

`conversation_preferences` and `cowork_global_instructions` are the two values returned by the Claude Compliance API user preferences endpoint, `GET /v1/compliance/organizations/{org_uuid}/user_preferences` (beta, Claude Enterprise only). They hold a member's saved instructions for claude.ai and for Cowork. Both are account-level settings. As a result, a member who belongs to several Claude Enterprise organizations shows the same text under each of them.